The Plugins API, which includes List Plugin Marketplaces (`GET /v1/organizations/plugin_marketplaces`) for reading the marketplaces that Plugins live in, is available to Claude Enterprise organizations only. Two groups are explicitly excluded: Claude Platform (Claude Console) organizations, and organizations that have HIPAA readiness enabled. Neither group can use the endpoint.